**Why a link in a previewed HTML file does nothing**

A click that has no effect in an HTML file Claude wrote can mean the link's address isn't written in the file's text. That happens, for instance, when a script builds the address at the moment you click. Ignoring such links is how Claude Desktop's HTML preview treats files kept in a folder on your computer, including where an organization uses its own model provider. Earlier versions of Claude Desktop may behave differently.